People pay too little attention to how quickly AI models have been changing over the last few years, even though today's models and tools are already great. That view was the core of the advice that Ramp's Chief Technology Officer, Rahul Sengottuvelu, offered to fellow CTOs who are figuring out how to adopt agents. He gave it in reply to a question from Boris Cherny during the "Office Hours with Boris Cherny" conversation called "Building for the model that doesn't exist yet."